A research software engineer, Wen, wants to rebuild Claude Code conversations message by message, combining exported events with the saved session transcript. His prototype matches on text and often picks the wrong entry.

Each class of Claude Code OpenTelemetry event carries a key that matches a transcript field:

- `message.uuid` on `user_prompt`, `assistant_response` and `api_response_body`
- `request_id` on the API events, persisted as `requestId` on the transcript's assistant entries
- `tool_use_id` on `tool_result` and `tool_decision`, on `assistant_response` events for messages sent with a tool, and on `safety_event` events except those for the end of a turn

Wen replaces text matching with these joins. The transcript entry format is internal to Claude Code and changes between versions, so the joins are version-specific rather than a stable contract. His pipeline can break on any release.